The `bedrock-runtime` endpoint on Amazon Bedrock lists thinking titles as beta on the Messages API, with no caveat about header rejection, for nine Opus, Sonnet and Haiku models. They are Claude Opus 5.6, Opus 5.5, Opus 5, Opus 4.8 and Opus 4.7, Claude Sonnet 5.6, Sonnet 5.5 and Sonnet 5, and Claude Haiku 5.5. Thinking titles are short status lines that stream while the model reasons. The warning that `thinking-display-titles-2026-12-01` might draw a 400 error on this endpoint concerns Claude 4.6 and earlier models.